**When did Claude start drawing interactive charts right inside the chat?**

Anthropic announced the capability on March 12, 2026. From that announcement, Claude could create interactive charts, diagrams and other visualizations in-line in its chat responses, meaning that the visual sits within the reply itself. Anthropic released the feature in beta in Claude's chat conversations, under the headline "Claude now creates interactive charts, diagrams and visualizations," and listed the product as the Claude apps. The visuals are custom ones that Claude builds during the conversation.